**Which AWS option lists Claude Mythos 5 for summaries in flight?**

A developer who wants Claude Mythos 5 to compact a conversation while turns keep arriving will not find it under Amazon Bedrock (bedrock-runtime) or Claude Platform on AWS. It sits on a different list, next to Claude Mythos 5.1, Fable 5 and 5.1, Haiku 5.5, Sonnet 5 and 5.5, and Opus 4.7, 4.8, 5 and 5.5. Those eleven are the models for which Amazon Bedrock supports the background compaction beta.